Each question sent to a town's zoning assistant travels with the full municipal code, and residents wait a while before anything starts. On the Claude API, time to first token, the delay before the response begins, has two parts. One is a floor that depends on the model. The other is the time to read whatever part of the prompt isn't cached. Sending the whole code uncached adds its reading time to every request.

Caching the repeated text targets that second part and leaves the model's floor in place. It is not a sure improvement, because the seconds saved can be too few to see. The developer times cached and uncached versions in one run, on the same questions and from the same client. She reports "can't tell" if the gap is inside the noise, and calls it a win only if her eval also shows quality held.